**Q: How long does an element reference like "ref_7" stay usable in the Claude Messages API browser toolset?**

It lasts until the page navigates or goes through a major re-render, after which it is stale. It is also scoped to the tab that produced it, so it doesn't carry over to another tab.

These references belong to the `BrowserRefTarget` type, which identifies an element on the page using a reference returned by a prior `read_page` or `find` result:

```json
{"type": "ref", "ref": "ref_7"}
```

`read_page` returns a structured accessibility tree with references in it, and `find` returns references for elements that match a natural-language description. Those two actions are where references come from, so after a navigation or major re-render, a new `read_page` or `find` call supplies current ones.